**Document rendering in the document-critique template**

The document-critique template in Anthropic's playground plugin renders markdown-style formatting line by line. Lines starting with three backticks are skipped and toggle `inCodeBlock`, opening or closing a code-block-wrapper div. Lines starting with "# " or "## " become h1 or h2 elements. Outside code blocks, regex replacements turn backtick spans into code elements and double-asterisk text into strong elements.

````javascript
// Skip ``` lines, wrap content in code-block-wrapper
if (line.startsWith('```')) {
  inCodeBlock = !inCodeBlock;
  // Open or close wrapper div
}

// Headers
if (line.startsWith('# ')) renderedLine = `<h1>...</h1>`;
if (line.startsWith('## ')) renderedLine = `<h2>...</h2>`;

// Inline formatting (outside code blocks)
renderedLine = renderedLine.replace(/`([^`]+)`/g, '<code>$1</code>');
renderedLine = renderedLine.replace(/\*\*([^*]+)\*\*/g, '<strong>$1</strong>');
````